# Reference: The 24 Tools of the CircleCI Connector for Claude

The CircleCI connector on the Claude marketplace connects Claude to a user's CI/CD (continuous integration and delivery) pipelines. Its listing names 24 tools, which are the individual operations that the CircleCI MCP (Model Context Protocol) Server makes available. The marketplace shows them in one alphabetical list. Sorting them by name gives four groups of seven, five, seven and five.

**Runs and workflows (7 tools)**
- `list_runs`
- `get_run`
- `list_run_workflows`
- `get_workflow`
- `list_workflow_jobs`
- `cancel_workflow`
- `rerun_workflow`

**Jobs (5 tools)**
- `get_job`
- `get_job_logs`
- `get_job_resource_usage`
- `list_job_artifacts`
- `list_job_tests`

**Deployments (7 tools)**
- `get_deploy_component`
- `get_deploy_environment`
- `list_deploy_components`
- `list_deploy_component_versions`
- `list_deploy_environments`
- `list_deployments`
- `rollback_deploy_component`

**Remaining tools (5 tools)**
- `download_usage_data`
- `get_me`
- `get_orb`
- `get_orb_source`
- `validate_config`

Most of the names begin with `get_` or `list_`: ten start with `get_` and nine with `list_`. The other five each start with a different verb. Two of those, `cancel_workflow` and `rerun_workflow`, belong to the workflow group. One, `rollback_deploy_component`, sits among the deployment tools. The last two, `download_usage_data` and `validate_config`, fall outside the run, workflow, job and deployment groups. Every one of the five job-level tools is a `get_` or `list_` tool.